The `input_schema` of the `send_to_user` tool, which lets a long, asynchronous Claude Fable 5 agent show the user text without ending its turn, declares one required string property named `message`:

```json
"input_schema": {
  "type": "object",
  "properties": {
    "message": {
      "type": "string",
      "description": "The content to display to the user."
    }
  },
  "required": ["message"]
}
```

On each call, the application takes that input and renders it directly in its UI. The tool result that goes back to Claude is nothing more than a simple acknowledgement.